**How do I tell Claude that the API behind my MCP tool is unreachable? Python SDK v2.**

Wrap the call in `try`, catch the exception that the connection library raises, and raise a `ToolError` with your own wording. In version 2 of the MCP Python SDK, `raise ToolError(...)` stops the tool function and sends the message to Claude. This example comes from a tool that lists meeting rooms, where `api` is the connection to a booking API and `httpx2` is the library providing it:

```python
from mcp.server.mcpserver.exceptions import ToolError

# Inside find_available_rooms:
try:
    rooms = await api.get("/rooms")  # call the booking API
except httpx2.RequestError:  # no response arrived
    raise ToolError(
        "The booking API isn't responding. "
        "Tell the staff member to try again later."
    )
```

The first sentence names the failure, and the second gives Claude its next step.